**Cursors for activity, tokens for the directory**

Moving through results works differently depending on which part of the Claude Compliance API is being read. Activity Feed requests advance with `before_id` or `after_id` cursors. Requests for directory data, such as organizations or users, advance with a token that the previous response supplied. The caller checks that `has_more` is `true`, copies the token exactly with no modification, and sends it in the `page` query parameter. The response field that holds this token is `next_page`.